**Detecting per-model weekly limits and credits-required limits (Claude Agent SDK, TypeScript)**

Per-model weekly limits became visible to Claude Agent SDK for TypeScript consumers in release 0.3.191. Utilization and reset times for each weekly window appear in the usage response's `model_scoped` array, and the `rateLimitType` value for such limits is `seven_day_overage_included`. A rate limit that requires credits could be detected earlier, from release 0.3.181, by reading `errorCode`, `canUserPurchaseCredits` and `hasChargeableSavedPaymentMethod`. Those three fields, along with `rateLimitType`, belong to `SDKRateLimitInfo`.